**Decision Guide: How Many Tools Should an MCP Server Expose?**

The `build-mcp-server` skill in the `mcp-server-dev` plugin (GitHub repository anthropics/claude-plugins-official) has a tool-design reference that ties the choice of design to the number of tools.

| Tools on the server | Recommended design |
|---|---|
| 1–15 | Give each action its own tool. This is the sweet spot. |
| 15–30 | Still workable. Audit for near-duplicates that could merge. |
| 30+ | Switch to search + execute, and optionally promote the top 3–5 to dedicated tools. |

**Is the ceiling enforced?** No. The reference describes it as context-window economics and not a hard protocol limit. Every tool schema costs Claude tokens on every turn, and thirty tools with rich schemas can consume 3–5k tokens before the conversation starts.

**Can any two tools be merged?** Not if the server is headed for the Anthropic Directory and the merge would combine a read with a write. Review requires those operations in separate tools and rejects a single tool accepting both GET and POST/PUT/PATCH/DELETE. A description that documents safe versus unsafe use does not rescue such a tool.

**What if two similar tools both stay?** Each description should then say when to use the other. In the reference's example, `get_user` reads "Fetch a user by ID. If you only have an email, use find_user_by_email." Its sibling `find_user_by_email` reads "Look up a user by email address. Returns null if not found."